**Q: I just got my Code-with-Claude Makers Cardputer kit and I'm still finding my way around Claude Code. How do I add the plugin that sets it up?**

The plugin is called cwc-makers, and you install it by typing one command in Claude Code:

```
/plugin install cwc-makers@claude-plugins-official
```

The part before the `@` is the plugin's name, and the part after it is the marketplace it comes from, `claude-plugins-official`. cwc-makers is one of Anthropic's own plugins there. The marketplace also carries a general warning to make sure you trust a plugin before installing, updating or using it. Once cwc-makers is installed, plug in the M5Stack Cardputer-Adv over USB-C and type `/maker-setup` to start onboarding.